**No error, but the old route is still there**

You dropped the `search` entry from `gateway.config.routes`, upgraded the release, saw nothing go wrong, and the route remained configured. On a Helm-deployed MCP tunnel, a Claude Platform feature in research preview, that outcome can happen when the upgrade merges with previously applied values, since a deep merge may fail to remove deleted routes without saying so. Check whether the command used `--reuse-values`. If it did, switch to a full values file, passed as `-f values.yaml` on `helm upgrade`.